A bike-share operator has restored its agent database, frozen the right agents again, and edited the configuration so idle sessions keep their files. The engineer reaches for `docker compose start` out of habit.

That command keeps the old value. On self-hosted Claude Managed Agents, the `0` set for `CMA_SANDBOX_WORKSPACE_KEEP` or `dispatcher.retentionDays` protects `/workspace` only if sandboxes start in a way that applies it. Workers start first. Then, on Docker Compose, he runs this from the terminal where he started the servers:

```
docker compose up --build -d
```

On Kubernetes, he runs `helm upgrade` on each release of the sandbox chart, which starts its dispatcher. If it stops on a conflict over `.spec.replicas` alone, he runs it again with `--force-conflicts`. He doesn't scale the dispatcher up first, and he avoids `helm rollback`, which can raise the value again.